Dmitri maintains a small bakery-ordering website alone on his Mac. He once told Claude Code, Anthropic's agentic coding tool, to remember a standing permission, and he is tired of confirming the same step every time.

Claude Code 2.1.345 changed auto memory so that Claude can again act on a go-ahead that the user asked it to remember, without asking each time. The changelog's example is "always push after you commit". The condition is that Dmitri asked Claude to remember it.

He also lets Claude operate apps on his Mac through computer use. The release changed that on macOS as well: when he types a new prompt, Claude can again use the apps that he allowed in the last 24 hours. An app he allowed this morning is therefore usable for his afternoon prompt.